# Runbook: Editing a User Profile's External Details on Claude Platform on AWS

Use this runbook to change `external_user_details` on a user profile, the record of an entity that the platform serves through the Claude API. The object holds details about that entity as the platform states them. In the example profile its fields are `account_status`, `country`, `email_hash`, `entity_type`, `name_hash`, `onboarded_at` and `reference_id`.

**Before running.** Export `AWS_REGION`, `AWS_ACCESS_KEY_ID`, `AWS_SECRET_ACCESS_KEY`, `AWS_SESSION_TOKEN`, `ANTHROPIC_AWS_WORKSPACE_ID` and `USER_PROFILE_ID`. The region appears twice, in the hostname and in the `--aws-sigv4` argument.

**Command.**

```bash
curl https://aws-external-anthropic.$AWS_REGION.api.aws/v1/user_profiles/$USER_PROFILE_ID \
    -H 'Content-Type: application/json' \
    -H 'anthropic-version: 2026-10-21' \
    --aws-sigv4 "aws:amz:$AWS_REGION:aws-external-anthropic" \
    --user "$AWS_ACCESS_KEY_ID:$AWS_SECRET_ACCESS_KEY" \
    -H "x-amz-security-token: $AWS_SESSION_TOKEN" \
    -H "anthropic-workspace-id: $ANTHROPIC_AWS_WORKSPACE_ID" \
    -d '{
          "external_user_details": {
            "account_status": "suspended"
          }
        }'
```

The access key and secret key go to `--user`, joined by a colon. The session token travels in `x-amz-security-token`, and the workspace ID in `anthropic-workspace-id`.

**What changes.** Only `account_status` is replaced. Fields such as `country` and `reference_id` aren't in the body, so they keep their stored values.

**Cautions.** Confirm each value before sending it. A field in `external_user_details` that has been set can be overwritten later but can never be cleared, and the API rejects `null` for it. The parameter also isn't accepted under the legacy beta headers `user-profiles-2026-03-24` and `user-profiles-2026-08-18`.